**Measurement Comes Before Optimization: Detectability in Claude Eval Hill-Climbing**

Hill-climbing on an eval means improving a Claude-powered app in rounds: run a fixed eval, read the failures, change the code or prompt, and run it again. The `/claude-api hillclimb` workflow holds back round 1 until a set of must-pass checks succeeds. Five of them concern the measurement itself:

1. The eval is able to detect the win being sought.
2. The mechanism behind the score is wired end-to-end.
3. The headline number recomputes from raw per-case results.
4. Grading of the baseline is fair and its ground truth is correct.
5. The model that served the requests and the runner's retry behavior are verified.

The first check is quantitative and rests on three numbers. The *noise floor* is the half-width of a paired-difference confidence interval on the target metric, the one the climb is meant to move. It is computed at the current n × R, where n is the number of cases and R is the number of reps per case. It comes from the baseline at the rep count that the baseline really used, not at a count planned for later. The *headroom* is the ceiling minus the baseline. The third number is the *smallest improvement the developer would act on*.

The noise floor is compared with the other two numbers separately, and it fails the check by being bigger than either. If it exceeds the headroom, even a change that reached the ceiling would stay inside the noise. If it exceeds the smallest actionable improvement, a gain that matters to the developer cannot be told apart from chance. In both cases the loop cannot show a real in-scope win, however good the changes are.